**One secret, two surprises**

Using the server API key from his team's vault, Dmitri scripted three agents for a crossword-puzzle generator on a self-hosted Claude Managed Agents server. Now he wants to view them in a browser.

The first surprise is at the door. The server's console, its built-in webpage, doesn't accept the server API key. The way in is **Continue with SSO**, which signs him in through the company's identity provider.

The second comes after sign-in. Dmitri holds the `developer` role, and his three agents aren't listed. An agent or session that was created with the server API key appears only to administrators, and the quickstart's agent and session are an example. An administrator can see the scripted agents for him. Agents that he creates under his own sign-in show up in his list.